`IBOData::GetBOMeetingIDList()` is how the Data role in the Zoom Windows Meeting SDK lists breakout rooms (BOs). It returns an `IList<const zchar_t*>*` of room IDs, and passing an ID to `GetBOMeetingByID(roomId)` yields that room's `IBOMeeting*`. The breakout rooms example in the meeting-sdk skill of the Zoom plugin for Claude reads a null list as "no breakout rooms" and tests each room pointer before using it.

```cpp
IList<const zchar_t*>* roomIds = data->GetBOMeetingIDList();
if (!roomIds) {
    std::cout << "[BO] No breakout rooms" << std::endl;
    return;
}
for (int i = 0; i < roomIds->GetCount(); i++) {
    const zchar_t* roomId = roomIds->GetItem(i);
    IBOMeeting* room = data->GetBOMeetingByID(roomId);
    if (room) {
        std::wcout << L"  Room: " << room->GetBOName() << std::endl;
    }
}
```